# Design note: an admin console for Claude Tag, built on the Anthropic PHP SDK

**Goal.** A Claude Enterprise organization wants one internal PHP tool for its Claude Tag settings, its roles and a few organization-wide actions. This note fixes the minimum version of the Anthropic PHP SDK.

**Claude Tag screens.** The base dependency is 1.3.0 (2026-10-23), which added Claude Tag endpoints for Claude Enterprise organizations. The Slack screen edits `reply_mode`, which 1.8.0 (2026-11-10) added to Claude Tag Slack channel settings. That release also put Claude Tag metrics into the analytics summaries and users reports, and the tool's dashboard reads both.

**Bundle instructions.** Administrators need to view and change the instructions of a Claude Tag Bundle. Version 1.9.0 (2026-11-16) supplied both halves: Update Bundle sets a Bundle's instructions, and Bundle began returning them.

**Roles.** Role-based access control (RBAC) roles are labelled with `display_name`, because 0.55.0 (2026-10-06) added that field and deprecated `name`. The role screen also shows `source` and handles error codes, both of which reached the RBAC Role read endpoints in 1.9.0.

**Organization actions.** The remaining screens rely on earlier additions:

- Telemetry destinations in the Admin API, and an endpoint for testing a destination, from 0.58.0 (2026-10-14).
- Workspace rate-limit updates in the Admin API, from 0.60.0 (2026-10-20).
- Signing organization members out everywhere, from 1.6.0 (2026-11-05).

**Decision.** The tool requires 1.9.0 or later, since Update Bundle and the RBAC `source` field are its newest dependencies.